Which keys you can make inside a given workspace on Claude Platform comes down to your role there. Being an organization developer and a member of the workspace is enough for a personal Developer API key scoped to it. Being an organization admin covers every workspace, because admins hold Workspace Admin in all of them. The workspace roles that allow both a workspace-scoped personal key and a legacy workspace key are Workspace Developer, Workspace Limited Developer, and Workspace Admin.